# Comparing List, Create, Update and Delete for Claude API Workspace Members

Among the Claude API's beta organization endpoints, the operations on workspace members can be told apart by two things: the HTTP method and whether the path ends with a user ID. In the paths below, `{workspace_id}` and `{user_id}` are placeholders for the ID of a workspace and the ID of a user.

| Endpoint | Method | Path |
|---|---|---|
| List Workspace Members | GET | `/v1/organizations/workspaces/{workspace_id}/members` |
| Create Workspace Member | POST | `/v1/organizations/workspaces/{workspace_id}/members` |
| Update Workspace Member | POST | `/v1/organizations/workspaces/{workspace_id}/members/{user_id}` |
| Delete Workspace Member | DELETE | `/v1/organizations/workspaces/{workspace_id}/members/{user_id}` |

**List and Create: one path, two methods.** Both address the path that ends in `/members`. A GET request there lists workspace members, and a POST request there creates a workspace member.

**Create and Update: one method, two paths.** Each of these is a POST request. The creating call stops at `/members`, whereas the updating call adds `/{user_id}` to name the member concerned. Seeing POST in a request is not enough to know which operation it is; the end of the path settles that.

**Update and Delete: one path, two methods.** These two share the longer path that carries both IDs. Sending POST to it reaches Update Workspace Member, and sending DELETE to it reaches Delete Workspace Member.

**List and Delete: different in both.** Listing uses GET on the shorter path, and deleting uses DELETE on the longer one. What they have in common is the prefix `/v1/organizations/workspaces/{workspace_id}/members`.